`FUSION_MCP_PORT` is the setting that the Claude for Manufacturing plugin uses when the port of its Autodesk Fusion connection has been changed. Fusion MCP Server, which runs locally from the Fusion desktop app, uses port 27182 unless the user picked a different one. The plugin's `known-systems.md` reference states the condition directly: "If you changed the port from 27182, set `FUSION_MCP_PORT`".